Reading the end of a citation range as inclusive makes an application mark one passage too many. Take a `search_result` block sent to the Claude Messages API with three text blocks in `content`, at positions 0, 1 and 2. When only the middle block is cited, the range is reported as starting at 1 and ending at 2, yet block 2 is not covered and `cited_text` holds the middle block's text alone. Counting starts at zero and the end is excluded, which is how `start_block_index` and `end_block_index` are defined in a `search_result_location` citation.